**If a server tool is strict and the call has bad input, does it still execute?**

It doesn't, with a single exception. Strict tool use in the Claude API is the mode, set with `strict: true`, that holds tool inputs to a JSON Schema. A strict call can still come out not matching, and a strict server tool runs only when the call does match its schema. A mismatched call therefore leaves that server tool unexecuted. Code execution is the exception: the rule that only matching calls run doesn't cover it, so don't count on a mismatch to prevent code execution from running.